**Wanting leading AI partners from the start**

Partnering with leading AI organizations was a goal from the outset for one Anthropic customer that went on to give Claude assistants to nearly 25,000 employees. The company is Travelers, and the person who voiced the goal is Lefebvre, quoted in Anthropic's case study as saying that Travelers wanted "to partner with leading AI organizations" and had wanted this "from the very beginning."